**Progressive disclosure and the cached prefix**

Input tokens on the Claude API are lowered through progressive disclosure: the request carries what the task needs, and the model fetches the remainder when it wants it. A long policy manual included in every prompt is the typical candidate. Moved behind a tool or skill, it is retrieved section by section.

None of the techniques in this family is applied blindly. Each comes with a skip-when condition that describes the case where it should be left alone. For the manual, one such case is that most calls consult most of the document anyway, because a document sitting in the cached prefix is cheap. The other is that the project's eval shows misses on cases that depend on rules the model must now go looking for.

The first condition assumes that prompt caching, the reuse of an unchanged request prefix, actually works in the project. A team with usage history can confirm this by checking that `cache_read_input_tokens` dominates regular `input_tokens` on a warmed-up loop. A team without history uses a cache probe, a disposable script that sends one representative request twice, byte for byte the same, and examines the usage on both responses. The probe fails, exiting with a non-zero status, when the second response reports zero `cache_read_input_tokens`. A failure means the second request read nothing from the cache, and caching is the lever to fix first.

The probe is billed in real tokens and needs approval before it runs. It may execute the project's tools, so requests whose tools mutate state are probed in a scratch environment.